**Stytch MCP Server: Email Template tools**

The Stytch MCP Server is the server behind the Stytch plugin in the Claude marketplace, and it enables AI assistants to programmatically manage a Stytch Project. For Email Templates it offers four tools:

```
createEmailTemplate
getAllEmailTemplates
updateEmailTemplate
deleteEmailTemplate
```

Together these let an assistant create a template, retrieve all templates, update a template and delete one. The plugin's description names Email Templates alongside Redirect URLs as things the server manages.